**A 400 when deleting a repository-synchronized Plugin**

An HTTP 400 is what a Claude Enterprise organization gets when it asks the Plugins API to delete a Plugin that is synchronized from a repository. Such a Plugin is removed at its origin, by taking it out of the repository. Deletion through the Claude API is reserved for Plugins whose marketplace is `manual`. That restriction belongs to the Delete Plugin endpoint, reached with `DELETE /v1/organizations/plugins/{plugin_id}`.